An IT director at a regional retailer has a standing rule for new analytics tools: she does not want another processing system to operate. The company already pays for a cloud data platform, and she wants to know where the work would actually run before she lets business teams adopt anything.

For Prophecy DataGPT, a Claude plugin for governed data work, Prophecy's answer is that everything runs on the platform the company already owns. It names three: Snowflake, Databricks and BigQuery. Prophecy states that there is no separate engine.

Her first check is therefore whether the retailer's platform is one of those three. If the company runs on BigQuery, for example, Prophecy's claim means the workflows that business teams build through DataGPT in Claude would run on that same BigQuery platform.